"It worked for our main workspace, so why not for this one?" asks a developer at an interior-paint color adviser, whose attempt to create a second workspace linked to the same Amazon S3 bucket returned `grant_required`.

If Anthropic approved only specific workspaces, that approval doesn't cover a new one. An Admin API Create Workspace request that includes customer-owned storage, a feature of the Enterprise Frontier Safeguards (EFS) beta, then fails with this code and no workspace is created.

The next step depends on the organization's retention arrangement. Without Legacy Zero Data Retention (ZDR), the route has three steps:

1. Create the workspace without a bucket.
2. Ask the Anthropic account team to have it approved.
3. Attach the bucket by updating the workspace's `inference_data_privacy.safeguards_storage`.

An organization that has Legacy ZDR doesn't follow those steps and contacts its Anthropic account team instead.